# How to Page Through Roles in the Claude Compliance API

This guide uses curl to retrieve every role in an organization from the List Compliance Roles endpoint of the Claude Compliance API.

**1. Send the first request.** Put the organization's UUID in `ORG_UUID` and a Compliance API key in `ANTHROPIC_COMPLIANCE_API_KEY`. The key travels as a Bearer token in the `Authorization` header:

```bash
curl https://api.anthropic.com/v1/compliance/organizations/$ORG_UUID/roles \
    -H 'anthropic-version: 2026-10-21' \
    -H "Authorization: Bearer $ANTHROPIC_COMPLIANCE_API_KEY"
```

**2. Choose a page size if the default does not suit you.** With no `limit` query parameter, a response holds at most 500 results. You can set `limit` to any number from 1 to 1000.

**3. Check `has_more`.** This boolean in the response tells you whether records exist beyond the ones you just received. When it is false, you have the full list.

**4. Request the next page.** When `has_more` is true, copy the value of `next_page` and send it as the `page` query parameter:

```bash
curl -G https://api.anthropic.com/v1/compliance/organizations/$ORG_UUID/roles \
    --data-urlencode "limit=1000" \
    --data-urlencode "page=$NEXT_PAGE" \
    -H 'anthropic-version: 2026-10-21' \
    -H "Authorization: Bearer $ANTHROPIC_COMPLIANCE_API_KEY"
```

**5. Repeat steps 3 and 4** with the token from each new response.

Handle the token as an opaque string, one whose contents your code never inspects. Do not parse or interpret it, because its format may change without notice. Note also that the names differ in each direction: the response field is `next_page`, while the request parameter is `page`.